**Questions about a clean `prefix_diff.py --scan` result**

These questions concern preserved thinking in the Claude API, which applies today to Claude Fable 5.2, Claude Mythos 5.2, Claude Fable 5.1, Claude Mythos 5.1, Opus 5.5+, Sonnet 5.5+ and Claude Haiku 5.5. Each `thinking` block's `signature` records the `system` prompt, `tools` and messages that came before it. Editing any of those later loses the reasoning after the edit or fails the request.

*What does the scan look for?*

```text
python3 shared/preserved-thinking-migration/prefix_diff.py --scan path/to/repo
```

This command from the preserved thinking migration workflow prints `file:line` leads, grouped by cause: timestamps and environment reads in prompt builders, slices of the messages array, tool lists mutated after session start, an opening message rebuilt from state, tool results trimmed afterwards, reminder tags removed by regex, filtered thinking blocks, round trips through the app's own message model, media caps and URL re-signing.

*It printed nothing. Is my application compliant?*

That is unproven. The scan matches regular expressions, and an application can phrase an edit in words that no pattern knows. Running the scan is optional, while reading the code by hand is mandatory.

*What should I look for by hand?*

One case is an agent whose system prompt names the callable tools while `tools` holds a single generic dispatcher. Each added or removed name is a system prompt edit. Keep that prompt fixed and append a message such as "You can now call X". Another case is an error handler that answers a 400 by stripping `thinking` blocks and retrying, with no record that it did so.

*It printed twelve leads. Do I report twelve bugs?*

No. Leads are a reading list. Read each one, then confirm it with the script's pair diff, which compares consecutive captured requests, or with the API's response.